A project tag in Claude Enterprise (beta) pairs a key with a value and sits on a claude.ai project. The tag key names the category being reported on, and the value is the code itself. With `cost_code` set to `CC-4410`, the tag key is `cost_code` and the value is `CC-4410`. The vocabulary differs slightly by surface: what the Admin API calls a tag key appears in claude.ai simply as a tag.